Searching a codebase for two words shows which Claude offering on Google Cloud it calls, but capitalization matters in Go. The Anthropic Go SDK writes the words in lowercase, while the Java SDK capitalizes them as the other Anthropic SDKs do:

```text
Go:    vertex.WithGoogleAuth()    googlecloud.NewClient()
Java:  VertexBackend              GoogleCloudBackend
```

A hit on `Vertex` (or `vertex`) in the client name means Claude Models on Google Cloud (Google managed). A hit on `GoogleCloud` (or `googlecloud`) means Claude Models on Google Cloud (Anthropic managed).